A freelance consultant works with several clients in the same task-management product. He wants a list of every shared space he has been added to, the people in each one, and whether each space is a full company account or just a simple shared area.

Three Asana REST API calls answer this, as documented in the asana-api skill of the asana plugin in anthropics/claude-tag-plugins. `GET /workspaces` lists the workspaces and organizations the caller belongs to. `GET /workspaces/{workspace_gid}` returns one of them, and its `is_organization` field distinguishes an organization from a bare workspace. `GET /workspaces/{workspace_gid}/users` lists that workspace's members.

```
GET /workspaces
GET /workspaces/WORKSPACE_GID
GET /workspaces/WORKSPACE_GID/users
```

He starts with the first call to collect each `gid`, Asana's string identifier, then uses it in the other two.